A logistics company's engineering lead has inherited a twenty-year-old shipping application and wants Claude to start assessing it, but she doesn't know whether her laptop is set up well enough for the work. The code-modernization plugin for Claude Code, in Anthropic's `anthropics/claude-plugins-official` repository, has a command for this moment: `modernize-preflight`. It is meant to be run first. It checks the environment, records where the code lives, and says what to fix before anything else runs.

Its arguments are:

```
<system> [target-stack] [--source <path>]
```

`system` names the application, `target-stack` optionally names the technology she wants to move to, and `--source` points at the directory holding the code. If she leaves out the stack and goes straight to `--source`, the second value starts with `--`, and the command tells Claude to read it as a flag, not as a stack.